A text-adventure game on Claude Mythos 5.1 runs for hundreds of turns. To keep requests small, the developer replaces older turns with a home-made recap and sends the last several turns untouched, Claude's reasoning included. The first request after each recap fails.

Claude Mythos 5.1 has preserved thinking, so the Claude API runs a prefix check on returned thinking blocks. The recent turns look unchanged, but their thinking was produced after the original earlier messages, and those messages are part of each block's prefix. Trimming, collapsing, or summarizing older turns changes that prefix and invalidates the thinking that follows.

Two fixes are available. The developer can let the API write the summary. Alternatively, he can keep his own recap and remove the thinking blocks from the turns he keeps.